Two setup files sit in the repository of a film-location scouting assistant: the one deployed last spring and another that a teammate added later. Anthropic has lost access to the team's Amazon S3 bucket, and the developer must pick one to repair from.

The role names settle it. This bucket is customer-owned storage for Enterprise Frontier Safeguards (EFS), in beta on Claude Platform, and its IAM roles have fixed names such as `anthropic-efs-ingest`. A setup like that gets restored as the same setup and shouldn't be moved to a different setup file. The file that was actually deployed is the reference.

The usual restore rules still apply. Terraform users rerun the original apply command, own-tooling users re-create identical roles, and CloudFormation users leave the stack alone and contact their Anthropic account team at once.